On a call with the organization owner, a water utility's developer reads out field names from a JSON log while the owner looks at a channel's page in claude.ai and sees none of those words. They need a translation list.

An owner can change the settings of the Claude Tag API (beta, Claude Enterprise organizations only) at **Organization settings > Claude Tag** in claude.ai, where a channel's page uses these labels:

| API setting | Label in claude.ai |
| --- | --- |
| `enabled` (a boolean) | **Enable Claude Tag in this channel** |
| `reply_mode` | **How Claude participates** |
| `guest_policy` | **How should Claude work in channels with guests** |
| `model` | **Model** |
| `environment_id` | **Environment** |

When the log shows `"enabled": false` for a channel, the owner should look at **Enable Claude Tag in this channel**. A question about `reply_mode` is answered under **How Claude participates**.